`generate_tool_call_response()` / `generateToolResponse()`, `max_iterations` and the take-over (sending the assistant message and tool results yourself to deny a call) all belong to the Claude SDKs. They are helper features of the tool runner, the beta component that automates the tool-calling loop, and none of them is a separate parameter of the Claude API. Their names and behavior depend on the SDK: Java takes over with `runner.setNextParams(...)`, for example, while Go has no take-over.